**I'm handling recording state in my Zoom Video SDK Windows app. The status is only started or stopped, correct?**

No, there are five states. According to the Zoom Video SDK Windows reference in the partner-built Zoom plugin (anthropics/knowledge-work-plugins), the `RecordingStatus` enum is defined like this:

```cpp
enum RecordingStatus {
    Recording_Start,
    Recording_Stop,
    Recording_Pause,
    Recording_Connecting,
    Recording_DiskFull
};
```

Code that checks only `Recording_Start` and `Recording_Stop` leaves out three values: `Recording_Pause`, `Recording_Connecting` and `Recording_DiskFull`. Watch the naming as well. The type is plain `RecordingStatus` with no `ZoomVideoSDK` in front, and its values use the short prefix `Recording_`.